**Q: Zoom plugin for Claude: which skills for meetings + webhooks + token refresh, and in what order?**

Four skills, chained in this order according to the plugin's "Meeting + Webhooks + OAuth Refresh Orchestration" guide:

1. `zoom-general` classifies the request.
2. `zoom-oauth` handles token brokerage and controls refresh.
3. `zoom-rest-api` creates the meeting.
4. `zoom-webhooks` receives real-time updates.

Token handling sits ahead of the REST call in the chain, and webhook reception comes last. The chain applies when a single solution has to create a meeting, process webhook updates and refresh OAuth tokens safely, all simultaneously.